**Why the extra 10-minute wait after connecting a workspace to our own EFS bucket? If objects are arriving, the change is obviously live.**

It's live on some servers. Anthropic's servers don't all pick up a storage change at once, so the first objects in your Enterprise Frontier Safeguards (EFS, in beta) bucket don't mean every request is covered. Until new objects arrive and 10 more minutes pass, the workspace's Sealed Safety Data might go to Anthropic-managed storage. Send only test requests with no sensitive data during that period. One exception applies on Claude Platform: for an existing workspace on Legacy Zero Data Retention (ZDR) that gets its first bucket, Anthropic retains no more of its data than on Legacy ZDR until the change takes effect.